Dynamic workflows in Claude Code are on by default for the Max, Ultra, Team, and Enterprise plans, and also when Claude Code is used via the API. Pro plan users can enable them in `/config`. Organization admins can manage the feature's availability in settings, and they have the option of disabling workflows through managed settings.